A new security lead asks which credentials exist for pulling compliance data from the company's Claude organizations. The only record is a wiki table that nobody has updated in months.

The current list comes with the Compliance API endpoint for effective organization settings:

```
GET /v1/compliance/organizations/{organization_id}/settings
```

Its `api_keys` array lists the Compliance API keys configured for the organization hierarchy, ordered by creation time ascending, so the oldest key is first. Each entry has `type` `"compliance_api_key"`, a unique `id`, the `name` given at creation, `created_at`, `created_by_id`, `is_active`, `scopes` (the permission scopes granted to the key) and the optional `expires_at`.

Key secret values are never included. The lead can rebuild the wiki table from this array, but cannot use it to recover a lost secret.